The pending result, `{"cache_miss_reason": null}`, appears in the `diagnostics` field when Claude API cache diagnostics had not completed its comparison by the time the response was serialized. This can occur when the response starts very quickly. The value shows neither that the request changed nor that it matched the previous one, so it is inconclusive. The right handling is to draw no conclusion for that turn and look at the result on the next turn.

```json
"diagnostics": {"cache_miss_reason": null}
```